**My prompt for Claude is 200 words long, so that's 200 tokens. Correct?**

You can't count on that, because tokens and words don't line up one to one. Tokens are the smallest individual units of a language model, and a whole word is only one of the things a token can be. A token may also correspond to a subword (part of a word), a single character, or even a byte in the case of Unicode. For Claude, how many characters a token covers depends on the model and the language, so a word count won't give you a reliable token total. Token counting with the model you plan to use returns the exact number.